**A stable prefix alone is not a cached prefix**

Keeping the start of a prompt identical from request to request makes cache hits possible on the Claude API, yet nothing is cached until the request asks for it. The request needs `cache_control`, supplied through the top-level automatic caching field or set on a content block as an explicit breakpoint.

This matters to teams adopting mid-conversation system messages, the `{"role": "system"}` entries appended within `messages` on supporting models so that the top-level `system` field stays untouched. Appending one does not produce a cache entry. Its caching benefit exists only in requests where prompt caching is already enabled.